# Worked Example: Defining a Three-Agent Swarm in Guided Mode

This walkthrough follows the multi-agent-swarm plugin's launch command, a Claude Code slash command that the command-development skill in Anthropic's plugin-dev plugin (repository anthropics/claude-plugins-official) shows as an example. Every question goes through AskUserQuestion, the tool that offers the user labeled choices. The user's answers below are illustrative.

**Choosing a size.** Asked "How many agents should we launch?", the user sees 2 agents (best for simple projects), 3 (good for medium projects), 4 (standard team size), 6 (large projects) and 8 (complex multi-component projects). The user picks 3 and then answers Guided to the "Task setup" question.

**Agent 1.** Guided mode loops from agent 1 to the chosen count, with four questions per agent: name, task type, dependencies and base branch for the PR. From the suggested names auth-agent, api-agent, ui-agent and db-agent, the user takes db-agent. The task types are Authentication, API Endpoints, UI Components, Database, Testing and Documentation, and the user picks Database, "No dependencies" and main.

**Agent 2.** The user chooses api-agent and API Endpoints. Because the "Dependencies" options are the previously defined agents plus "No dependencies", db-agent now appears and is selected. The base branch, chosen from main, staging and develop, is main again.

**Agent 3.** For ui-agent with UI Components, the dependency list holds db-agent and api-agent. The question sets `multiSelect: true`, so the user can select both.

**Finishing.** With all details stored, the command tells Claude to ask for the project name, generate the task list in the proper format, save it to `.daisy/swarm/tasks.md`, show the user that path, and launch using the generated list.